**"Encode the brand as a skill" (Claude Academy use case)**

"Encode the brand as a skill" is a Claude Academy use case in the Design category, built on Claude Cowork and listed at about 15 minutes. It follows a design team as it turns its brand documents, such as guidelines, a voice and tone doc and design tokens, into a shared skill named /on-brand. A skill here means a reusable command rather than a single reply. The stated goal is that every Claude output across the organization stays on-brand.